**Worked example: which thinking windows does the Claude API accept?**

Take a conversation on Claude Haiku 5.5, a model with preserved thinking, so replayed `thinking` blocks are verified against what came before them. It has five assistant turns whose thinking is labeled T1 to T5. Adjacent thinking blocks inside one turn count as a single unit.

| Thinking sent | Result |
|---|---|
| T3 T4 T5 | Accepted: oldest run dropped from the front |
| T1 T2 T3 | Accepted: run dropped from the back |
| T2 T3 T4 | Accepted: both ends dropped |
| T1 T2 T4 T5 | T4 and T5 fail: gap in the middle |

Reordering blocks fails too. When a compaction block is in the history, a front run begins with the oldest thinking after that block.

Suppose a 400 rejects T4. The harness strips T4 and T5, retries with T1 to T3, and stores the fact that it stripped. Had the history included a `role: "system"` message or two same-role messages back to back, the correct move would have been removing every thinking block.

Now the user forks the conversation after turn 3. A branch that replays turns 1 to 3 unchanged keeps their thinking. Any other new conversation cannot inherit the reasoning and opens with a summary.

Finally, imagine two users share a session key by mistake, and T2 lands in the other user's transcript. The check reports `kind=unrelated` with `pattern=foreign_prefix`, which signals a keying bug to fix and not an edited prefix.